An office manager at a small accounting firm is fielding questions from colleagues who use Claude on their phones. Some are on the firm's Team plan, one intern has a Free account, and a partner pays for Max personally. They want to know who can talk to the app instead of typing, and whether anyone has to upgrade first. Nobody does. Dictation, the feature of Claude for iOS and Android that converts speech into a written prompt, is available to all Claude users on the Free, Pro, Max, Ultra, Team, and Enterprise plans. One qualification matters for the colleague who prefers to speak Portuguese: dictation in languages other than English is in beta. Each person starts by tapping the microphone icon on the right side of the chat input field in a new chat.